**Should a PDF go to Claude as a file or as page images when positions matter?**

For work that depends on coordinates, such as marking the tables in a report, page images prepared by the developer are the right input. Render each page yourself, resize it in advance to the size Claude processes, and the returned pixel positions match the image in hand. Sending the PDF itself gives no dependable mapping from coordinates to page, since Claude's PDF support turns pages into images on the server at dimensions outside the developer's control.